**Site questions persist in Claude Desktop 20.3155**

A user on version 20.3155 of Claude Desktop on third-party (3P) can put a task in **Skip all approvals** and still be asked about sites that Claude reaches through the Claude in Chrome extension. In this version the question stays until the user turns on a second, browser-specific option, **Skip all approvals in Chrome**. Admin-blocked sites remain unavailable regardless, and each action on a site rated high-risk by Anthropic still brings a question.